Sign in with Claude (beta) comes with a security rule for desktop, mobile and command-line (CLI) apps. If such an app waits for the result of a sign-in, the developer must not let it get that result from the developer's back end. Polling the back end is one example of the pattern to avoid. The risk is that someone else could sign in as the app's user.